**One error handler for the whole connector flow?**

*I'm writing a single function that sends failures onward during sign-up from our Claude connector. There are two `state` values in play, mine and Claude's. Which one goes out, and does every failure take the same route?*

Send Claude's. In sign-up from a connector, which uses signing in with Claude (a beta service), Claude first sends an authorization request to your server. Outcome redirects such as `error=access_denied` and `error=server_error` use the `redirect_uri` and `state` from that request.

Your function needs two exceptions. An unmatched `state`, or a missing or wrong `iss`, goes to an error page on your own site. A request that you saved more than 30 minutes ago gets no redirect at all.